Fatima tries to add a database server to her team's shared project configuration, and the command stops without writing anything. A teammate had written the project's `.mcp.json` by hand months earlier.

This is intended behavior. Claude Code 2.1.327 (November 17, 2026) changed `claude mcp add --scope project` to stop, instead of overwriting the file, when `.mcp.json` lists its MCP (Model Context Protocol) servers at the top level with no `mcpServers` key. Stopping leaves the teammate's file as it was.

Fatima should open `.mcp.json` and look at its outermost level. If server names sit there directly and no `mcpServers` key exists, that layout triggered the stop. She can move the entries under an `mcpServers` key and then run `claude mcp add --scope project` again.